**The model added to the Foundry SDK on 2026-09-28**

One new model identifier reached Anthropic's TypeScript Foundry SDK in the release of 2026-09-28. That release was version 0.5.0, and the identifier was `claude-sonnet-5-5`. A developer checking whether an installed copy of the SDK includes that addition can compare version numbers: 0.4.0, dated 2026-06-18, came before it, while 0.6.0, dated 2026-10-14, came after.